**We report spend per agent run to an internal dashboard. With a task budget set, how do we compute it, and will it match what the model tracks?**

Sum the token usage from every request in the loop; that is how to track spend client-side under the Claude API's task budgets beta (header `task-budgets-2026-03-13`). The result might not match the model's number. The server-side countdown that `claude-sonnet-5-5` or another supported model sees reflects tokens it has processed in the current agentic loop. Tokens that you merely resend between requests are outside that count. A client that includes the full conversation history in each follow-up request can therefore arrive at a total that differs from the budget Claude is tracking. The response has no remaining-budget field to reconcile against.